**Q: I've written several protocols but not with the anthropics/healthcare clinical-trial-protocol skill's NIH/FDA template. I take it that 4.1 Overall Design just flags dose escalation, interim analysis and stratification, with the detail living later on?**

That's right, and Section 4.1 names the destinations. Dose escalation or dose-ranging details should be contained in Section 6.1.2, Dosing and Administration. If an interim analysis is planned, 4.1 notes it and refers to details in Section 9.4.6, Planned Interim Analysis. For stratification, 4.1 does slightly more than flag it: the writer notes whether the study includes any stratifications, identifies the stratification planned (the template's examples are sex, race/ethnicity, age and dose), and refers to details in Section 9.4.7, Sub-Group Analyses.